**Code review: adding an extra field to Claude API calls in TypeScript**

A pull request tries to send an undocumented field, here called `baz`, with the Anthropic TypeScript SDK (`@anthropic-ai/sdk`):

```typescript
const message = await client.messages.create(
  {
    max_tokens: 1024,
    messages: [{ role: "user", content: "Hello, Claude" }],
    model: "claude-opus-5-6"
  },
  { body: { baz: "undocumented option" } }
);
```

**Blocking: `body` overwrites the request.** The `body` request option is a replacement for the entire body, with no merging. This call goes out without `model` or `messages`. Put the field among the ordinary parameters and mark it for the compiler. The SDK doesn't check requests against their types at runtime, and extra parameters on a `POST` usually travel in the body.

```typescript
const message = await client.messages.create({
  max_tokens: 1024,
  messages: [{ role: "user", content: "Hello, Claude" }],
  model: "claude-opus-5-6",
  // @ts-expect-error baz is not yet public
  baz: "undocumented option"
});
```

**Note for the follow-up on batches.** The inline approach won't carry over to `client.messages.batches.retrieve()`. Since that method has no query or body parameters of its own, the SDK discards extras silently, as it also does on `DELETE` requests. Those calls are where the `query` and `body` request options belong, passed as the final argument:

```typescript
await client.messages.batches.retrieve(id, {}, { query: { baz: "value" } });
```

Keep in mind that `query` replaces as well: whatever query parameters a method would send must be repeated inside it. If an additional header is needed, use the `headers` request option.